**Users of our coding helper find it distracting when it pauses to say "actually, I misnamed that earlier." We moved to Claude Opus 5 recently. Is this new, and can I tone it down?**

Claude Opus 5 does narrate corrections to its earlier statements more than prior models, and user-facing products often don't want that. You can restrict it to the corrections that matter with a prompt like this:

```text
Only correct an earlier statement when the error would change the user's code, conclusions, or decisions. State corrections plainly and briefly, then continue the task. For slips that change nothing for the user, make the fix and move on without noting it.
```

With this prompt, an error that affects the user's code still gets flagged in a few words, and a harmless slip is fixed without comment.